**Who converts a model name for Bedrock, Google Cloud, or Foundry?**

The self-hosted Claude Managed Agents server does, not the agent author. A definition written while the server called the Claude API keeps working after a switch to Amazon Bedrock, Claude Models on Google Cloud (Google managed), or Microsoft Foundry, provided the new provider serves that model. For a model released after your server's version, you might need to add it to the server's settings. In the definition itself, keep writing the Claude API ID, such as `claude-opus-5-6`.